The Transaction List by Date report is the QuickBooks report that gives the month-end-prep skill, part of Anthropic's small-business plugin, its transaction register. Claude is told to pull this report, or an equivalent, for the target month. It holds the line-item detail that the skill relies on for two checks: flagging transactions that are uncategorized and detecting transactions that are duplicates.